**Encoding the `Mcp-Name` header in MCP Streamable HTTP**

`Mcp-Name` is the Model Context Protocol (MCP) request header that carries `params.name` or `params.uri` on `tools/call`, `resources/read` and `prompts/get` requests. In the Streamable HTTP transport of protocol version 2026-07-28, it follows the same Base64 sentinel encoding rule as `Mcp-Param-{Name}` headers. Tool and prompt names are only SHOULD-constrained to header-safe characters, so a name or resource URI outside the safe set is carried like this:

```text
Mcp-Name: =?base64?{Base64EncodedValue}?=
```